Long instructions for a patent-search assistant live in a text file that an analyst edits weekly, while the developer prefers to type the agent's name and model on the command line. Until now, a small script has glued the pieces into one JSON body.

The `ant` CLI makes that script unnecessary, because one command can take flags and a document on standard input (stdin) together. It merges the document's fields with the flags, and flags take precedence when both set a field.

```bash
ant beta:agents create \
  --name "Researcher" --model '{id: claude-opus-5-6}' <<'YAML'
system: "@./prompts/researcher.txt"
YAML
```

Here the name and the model come from flags. The system prompt comes from the file, since a quoted path with an `@` prefix inlines that file's contents. Agents are a beta resource, and commands under `beta:` send the `anthropic-beta` header automatically.